A small team is starting a contract-drafting assistant for property managers. They have no model in their code yet and want a sensible first pick that can read a whole folder of leases in one request.

Claude Opus 5.6 is the current Opus and the default model on Claude Platform, which makes it the natural starting point. Its context window holds 1M tokens, enough for a large stack of leases, and it can produce up to 128K output tokens.

For budgeting, Claude Opus 5.6 costs $4 per million input tokens (MTok) and $20 per million output tokens, and prompt-cache reads cost $0.20 per MTok. Those are the same prices as Claude Opus 5.5, which it succeeds. Thinking is always on for Claude Opus 5.6, and `effort` defaults to `medium` when a request doesn't set it.